Python code that looks only for `taskId` can miss todo updates in a Claude Agent SDK message stream. Claude Code repairs `id` or `task_id` to `taskId` before it executes a `TaskUpdate` call, but the stream still shows the raw key. Chaining `block.input.get()` calls with `or` covers all three spellings on the streamed `ToolUseBlock`. The same method reads the update's `status`, and reads `subject`, with an empty-string default, for the title of a task added by `TaskCreate`.

```python
if block.name == "TaskCreate":
    print(f"+ {block.input.get('subject', '')}")
elif block.name == "TaskUpdate" and block.input.get("status"):
    task_id = block.input.get("taskId") or block.input.get("id") or block.input.get("task_id")
    if task_id:
        print(f"  {task_id} -> {block.input['status']}")
```